**Does "run the eval in the background" still apply when hill-climbing headless?**

*I've done `/claude-api hillclimb` interactively, where the eval is a background `Bash` call. Now I'm scripting it.*

It depends on which headless mode you use. In a one-shot `-p` run, the eval has to run in the foreground, because background work is stopped when the run ends. An SDK session that stays open is different: there the runner is launched just as in an interactive session, as one `Bash` call with `run_in_background: true` and a `timeout` that covers the run. Neither headless mode has a conversation to keep free, so the deciding factor is whether the session stays open.